**Matching requirements to tools: five short cases**

Each case states something that a developer wants from an agent in Claude Managed Agents, a beta feature that uses the header `managed-agents-2026-04-01` and is available on the Claude API, Amazon Bedrock and Claude Platform on AWS.

**Case 1: rename a function across a project in the sandbox.** Built-in tools cover this, and the agent uses them autonomously during a session. `glob` finds files by glob pattern, `grep` finds text by regex pattern, `read` opens a file, `edit` replaces a string in it, and `write` saves a file to the sandbox filesystem.

**Case 2: run the build afterward.** The `bash` tool executes bash commands in a shell session. If the session has async tools, tool calls come from scripts, and more than one script can use the shell.

**Case 3: look up an order in the developer's own application.** A custom, user-defined tool fits. The application runs it and sends the result back so that the task can continue. If an MCP server already provides the tool, the MCP connector is the route.

**Case 4: search the web from an agent on Amazon Bedrock.** Neither `web_search` nor `web_fetch` is available on that platform. AWS's Web Search Tool, used through Amazon Bedrock AgentCore Gateway, provides web search there.

**Case 5: know what remains after a session.** Sessions are stateful, and a transcript persists until you delete it. Managed Agents is not eligible for zero data retention (ZDR), apart from self-hosted Managed Agents under Legacy ZDR.